# Troubleshooting Claude Code: resuming, Desktop and debug logs

**`claude --continue` opens the wrong conversation.**
The flag (short form `-c`) loads the most recent conversation in the current directory. That search includes finished background sessions and sessions that added this directory with `/add-dir`. It passes over sessions created with `claude -p` or the Agent SDK, as well as sessions whose first prompt was `/loop`. To include those skipped sessions, run:

```bash
claude -p --continue "query"
```

**`claude --desktop` does not work with a prompt or extra flags.**
`--desktop` opens the Claude Desktop app on the current directory and exits, with no session started in the terminal. It takes no prompt and no flags other than `--verbose` and the `--debug` flags. With a Claude subscription, `--continue`, or `--resume` plus a session ID, opens that session in Desktop. The flag needs Claude Code v2.1.285 or later.

**A debug filter has no effect.**
Look for a space between the flag and the categories. A space-separated filter switches debug mode on but filters nothing, because the filter binds only with `=`:

```bash
claude --debug='mcp,startup'
claude --debug='!mcp'
```

**Debug logs are missing from the `CLAUDE_CODE_DEBUG_LOGS_DIR` location.**
Check whether the command includes `--debug-file <path>`. That flag writes debug logs to the file you name and takes precedence over the environment variable. It also enables debug mode implicitly, so this command is enough on its own:

```bash
claude --debug-file /tmp/claude-debug.log
```